Before her team starts using a new crypto data add-on in Claude, Lena, an operations lead at a small research shop, wants a complete inventory of what it can call, so she can write a short internal note listing its functions by name.

The CoinGecko connector for Claude, listed in the Claude marketplace, brings live crypto market data into Claude through twelve tools. Its listing names them as follows:

- compare-coins
- get-categories
- get-coin-history
- get-coin-info
- get-coin-market-chart
- get-coin-markets
- get-crypto-news
- get-global-market
- get-top-gainers-losers
- get-trending
- search-coingecko
- send_feedback

Lena copies the names exactly. Eleven of them use hyphens, while send_feedback uses an underscore, a detail she keeps in her note so that the identifiers match the CoinGecko listing.